A property management portal shows a status badge beside each maintenance-triage agent. Today it guesses the state with a timer: no output for a while turns the badge red.

Claude Managed Agents (beta) reports state directly through four session status events:

- `session.status_running`: the agent is actively processing.
- `session.status_idle`: the agent finished its current task and is waiting for input. A `stop_reason` field says why it stopped (`stopReason` in Java and PHP, `StopReason` in C# and Go).
- `session.status_rescheduled`: a transient error occurred and the session is retrying automatically.
- `session.status_terminated`: the session ended, from an unrecoverable error or because it was archived.

Mapping the badge to these events removes the timer. A rescheduled session deserves a "retrying" label, since the retry happens without the portal's help. A terminated session is not always a failure, because archiving produces the same event.